A product analyst at a logistics firm, Kwame, keeps hearing the same pain points from teams using the Model Context Protocol (MCP). He has no patch to offer, only examples and a sense that others face the same trouble, and he wants somewhere to compare notes.

An MCP Interest Group (IG) suits this. As defined in SEP-2149, the governance proposal created on 2025-01-15 with Final status, Interest Groups facilitate discussion and knowledge-sharing around a topic area in order to identify problems and gather requirements. Their outputs are problem statements, use cases and recommendations, whereas Working Groups deliver proposals, reference implementations and code. Kwame can bring his logistics examples as use cases and help shape a problem statement. Active contribution is expected in Interest Groups too. Because SEP-2149 is a historical record, the current MCP specification and changelog take precedence.